A consultant juggling four client repositories opens the session list on his phone and sees entries like `myhost-graceful-unicorn`. He can't tell which belongs to which client.

These are Claude Code Remote Control sessions, local sessions reachable from claude.ai/code or the Claude app. Claude Code chooses each title in this order:

1. The name passed to `--name`, `--remote-control` or `/remote-control`
2. The title set with `/rename`
3. The last meaningful message in existing conversation history
4. An auto-generated name like `myhost-graceful-unicorn`, where `myhost` is the machine's hostname or the prefix set with `--remote-control-session-name-prefix`

His sessions fell through to the last option. An explicit name ranks first, so he passes one when starting:

```bash
claude remote-control --name "Bakery Storefront"
claude --remote-control "Bakery Storefront"
```

The first line starts server mode, and the second starts an interactive session. From an existing terminal session, `/remote-control Bakery Storefront` sets the title as well.